Relative sizing ranks a proposed Claude API latency change as largest, medium or small and attaches no numbers to it. It is the fallback for a lever, meaning a change that may shorten the wait, whose live documentation page could not be fetched and for which no stored reference provides the figures. In that situation no price, limit or other figure is stated for the lever.